**Eleven top-level keys, none of them optional**

Nine plain fields and two nested objects describe an Access Transparency event in one leaf schema of the beta transparency log (Claude Compliance API). The plain fields are `id`, `type`, `created_at`, `accessed_at`, `organization_id`, `organization_uuid`, `workspace_id`, `accessor_department`, and `reason_code`. The first object, `actor`, nests `type` and `email_address`. The second, `resource_details`, nests `type`, `id`, and `parent`. All eleven are required, and the schema allows nothing optional beside them. A leaf, meaning the log entry for one event, that is built on this schema starts with the byte for version `0x01`.